**Q: Someone told me the claude-code-security-review docs refer to a sample instructions file aimed at industry-specific weaknesses. Is that true, and what does it cover?**

It is true. The custom security scan instructions documentation in the `anthropics/claude-code-security-review` repository points to `examples/organization-specific-scan-instructions.txt`. The documentation describes it as an example set of instructions that customize Claude Code to look for industry-specific security weaknesses. Those include compliance checks (GDPR, HIPAA, PCI DSS), financial services security, and e-commerce specific issues. Custom instructions are the extra vulnerability categories that the Claude Code Security Reviewer Action reads from the file named in its `custom-security-scan-instructions` input.